**Generated prompts compared with a beginner's hand-written prompts**

Prompts written by hand by newcomers to prompt engineering are often outperformed by generated ones, according to Anthropic, though the company cautions that generated prompts do not always give perfect results. Because the generated templates can be edited, users are able to adjust them quickly. Anthropic made these statements on May 20, 2024, about the prompt generator in the Anthropic Console, where Claude produces a prompt template from a user's description of a goal.